**Ranking request changes by how much Claude API prompt cache they destroy**

Prompt caching on the Claude API reuses a previously processed prefix of the prompt. The cached prompt has three tiers in render order: `tools`, then `system`, then `messages`. A change invalidates its own tier and every tier after it, and the earlier tiers stay cached. Request changes can therefore be ranked from most to least destructive.

**Rank 1: nothing survives.** A model switch discards the tools, system and messages caches. So does any edit to the top-level tool definitions, whether a tool is added, removed or merely moved to another position in the list. These two kinds of change are the only ones that force a complete rebuild on every model.

**Rank 2: only the tools survive.** Rewriting the top-level system prompt leaves the tools tier intact and costs the system and messages tiers. Three other changes land at the same rank even though they don't look like prompt edits: a different `speed` value, turning web search on or off, and turning citations on or off.

**Rank 3: tools and system survive.** Altered message content, changed images and a different `tool_choice` invalidate only the messages tier. An application can set `tool_choice` differently on each request and keep its cached tool definitions and system prompt, although it does lose the cached conversation.

**Unranked: `thinking` and `effort`.** These always cost the messages tier, and whether they also cost the first two tiers depends on the model.

Consider a request with a long tool list, a long system prompt and fifty turns of history. Reordering two tools reprocesses all three parts. Toggling citations reprocesses the system prompt and the history. Changing `tool_choice` invalidates only the cached history.